Several old revisions in a travel-booking agent's memory store have turned blank, and team lead Mariana Ryan wonders whether the agent wiped its own history.

The field to read is `redacted_by`, returned for memory versions by the Claude API's beta List Memory Versions endpoint. It names who redacted a version, and it is `null` if the version has not been redacted. Agents do not have a redact capability, so in practice the value is always one of three actor types: an `api_actor` (a direct API caller, identified by `api_key_id`), a `user_actor` (a human, identified by `user_id`) or a `service_account_actor` (a workload, identified by `service_account_id`).

Mariana looks for versions with `redacted_at` set and reads `redacted_by` on each. That points her to a key, a teammate or a service account, not to an agent session.